**Where can I read the source for the GPL packages in the Claude Managed Agents sandbox image? Is there a container I run?**

There is an image, but it holds files only, so you copy them out. Each release of the self-hosted Claude Managed Agents sandboxes publishes `cma-sandbox-source` under the same tag as the `cma-sandbox` image. It contains the source of that image's GPL and LGPL packages: Alpine's build recipes and patches, plus the upstream archives they name.

Replace `<version>` with your sandbox image's tag:

```sh
docker create --name cma-sandbox-source us-docker.pkg.dev/anthropic-public-registry/sandboxes/cma-sandbox-source:<version> -
docker cp cma-sandbox-source:/src . && docker rm cma-sandbox-source
```

The trailing `-` belongs to the first command. The second copies `/src` to your current directory and removes the container.